**Does time sync between servers matter when Keycloak accepts grants from a self-hosted Claude Managed Agents deployment? Ours drift about a minute apart.**

It matters, and a minute is too much. The clocks on Keycloak and on the deployment's servers must differ by less than 30 seconds. When a call that must work gets an `answer` of `invalid_client` or `invalid_grant` in the session's deployment log, the clocks can be the cause, although they aren't certain to be. While you test the realm, a call that must work is, for example, the one you make after undoing a deliberate change. Bring the difference under 30 seconds before you begin the setup.